A cinema chain's showtime-entry bot was built with a minimal executor that has no routine for returning a close-up of part of the screen. It never needed one: its `computer_20251124` entry left `enable_zoom` unset, and that field defaults to `false`.

The default flips during migration. The computer use toolset `computer_toolset_20260801` ships with its `zoom` member, the action that lets Claude inspect a region at full resolution, enabled by default. The developer has two choices. To keep things as they were, he turns the member off in `configs`:

```json
{
  "type": "computer_toolset_20260801",
  "configs": {
    "zoom": { "enabled": false }
  }
}
```

The alternative is to leave `configs` out entirely. Claude can then zoom, and the application must implement the action, since it runs every call itself. Carrying `enable_zoom` over is not an option, because the toolset rejects that field.